**`extract_text_with_ocr`**

`extract_text_with_ocr` is a Python function in the PDF skill's advanced reference (`skills/pdf/REFERENCE.md`, in Anthropic's anthropics/skills repository). It is the fallback for scanned PDFs and relies on OCR, optical character recognition, which reads text from images. The function turns the pages into images with pdf2image's `convert_from_path(pdf_path)`, passes each image to `pytesseract.image_to_string(image)`, and returns the concatenated text.

```python
import pytesseract
from pdf2image import convert_from_path

def extract_text_with_ocr(pdf_path):
    images = convert_from_path(pdf_path)
    text = ""
    for i, image in enumerate(images):
        text += pytesseract.image_to_string(image)
    return text
```